# Self-test: scoring rules for Claude Fable 5.2 on SWE-bench Pro

Each case concerns Anthropic's internal runs on its subset of the SWE-bench Pro coding benchmark. Decide how it was handled before reading the ruling.

**Case 1. A request to Claude Fable 5.2 on the Messages API uses the default effort.**
Ruling: the effort level is `high`. Anthropic made one run at `high` and one at `low`.

**Case 2. An attempt is cut off by the 16,384-token cap on a turn.**
Ruling: it is a failure. This happened to 8 of the 463 Claude Fable 5.2 attempts at `high` and none at `low`. For comparison, the cap cut off 2 Claude Opus 5.5 attempts at `xhigh`, none at its `low`, `medium` or `high`, and no Claude Sonnet 5.5 attempt at `medium` or `high`.

**Case 3. A safety monitor in the evaluation environment stops an attempt whose changes already pass the tests.**
Ruling: it is also a failure. One further `high` attempt ended this way, and dropping it would give 96.5%.

**Case 4. A problem's reference solution fails without network access.**
Ruling: the problem is excluded. Claude Fable 5.2's grading containers had no network access, which broke 15 of the 478 problems used for Claude Opus 5.5 and left 463. The Claude Fable 5.1 and Claude Opus 5.5 figures placed next to it were graded with network access, so the problem set matches and the grading setup does not.

**Case 5. An attempt needs a dollar cost.**
Ruling: it gets an estimate. Anthropic's metering treats a request's prior prompt as a cache read and its new tokens as a 5-minute cache write, as a customer is metered. For Claude Fable 5.2 the rule was applied to attempt totals, not to individual requests.